The research plan in Claude Cowork is the plan that Cowork builds for a task such as market sizing, and it is visible in the sidebar. It should be reviewed before it runs. The user checks three things in it: that it covers the right segments, the right geographies and the right frameworks. That check belongs before the point at which Claude starts pulling data.